Getting a download URL for a stored file and cancelling an upload to storage are handled by `get_storage_file_download_url` and `cancel_storage_upload`. Listing profiles and transactions for EDI, short for electronic data interchange, falls to `list_edi_profiles` and `list_edi_transactions`. These two storage tools and two EDI tools are part of the Celigo connector for Claude.